The chief operating officer of a mid-sized distributor has time to customize Claude for only a couple of departments this quarter, and he asks where the effort fits best. Anthropic's guidance on Cowork plugins, which are bundles of skills, connectors, slash commands, and sub-agents that make Claude a specialist, speaks to that question. According to Anthropic, plugins work for any use case, so no department is ruled out. The company adds that they are especially powerful for tailoring Claude to specific job functions, and it names sales, legal, and financial analysis as examples. Following that guidance, the executive could begin with his sales, legal, or finance staff, and Anthropic's open-source collection for Cowork includes Sales, Legal, and Finance plugins to start from.